A university's desktop support lead, Hannah, has been asked to roll Claude out to spreadsheets, documents, slides and email. She assumes one deployment file will cover all four apps.

She needs two. The manifest builder in the claude-for-msft-365-install plugin takes a host argument and produces one file per host. The `office` host covers Excel, Word and PowerPoint and uses the template `pivot.claude.ai/manifest.xml`. The `outlook` host covers Outlook mail and calendar and uses `pivot.claude.ai/manifest-outlook-3p.xml`. Outlook has its own template because Microsoft's `MailApp` schema is distinct from the `TaskPaneApp` schema that Excel, Word and PowerPoint share. Hannah runs the script once per host:

```bash
node "${CLAUDE_PLUGIN_ROOT}/scripts/build-manifest.mjs" office manifest.xml <provider keys>
node "${CLAUDE_PLUGIN_ROOT}/scripts/build-manifest.mjs" outlook manifest-outlook.xml <provider keys>
```

Here `<provider keys>` stands for the `key=value` settings of her chosen cloud.